Quadratic cost growth describes how the price of an agentic task on the Claude API scales: roughly with the square of the turn count. It follows from the fact that every turn resends the entire conversation, including the system prompt, tool definitions and all prior turns. More turns mean more requests, and each later request is also bigger. By this approximation, a task with twice as many turns costs about four times as much.